**Our onboarding fires a test message the instant the OAuth code exchange finishes, and once in a while it gets a 403 `user_profile_billing_not_authorized`. Is it a race?**

It can be. A new connection in Claude Platform OAuth linked billing (beta), meaning the record that ties the customer's Claude organization to your user profile, usually works at once but can take about 10 seconds after the code exchange. When the connection is that new, wait until about 10 seconds have passed since the exchange, then send the request once more.

Those first seconds are the exception. Otherwise, repeating a request that was refused with `402` or `403` doesn't help while the cause lasts, so find and fix the cause.